An orthodontic chain has stopped buying the appointment-reminder assistant that a dental software firm runs on Claude, and the firm's on-call engineer has only a sticky note reading "shut them down" to work from. The chain was served under Enterprise Frontier Safeguards (EFS), a program that Anthropic approves per customer and that the firm offers as a platform.

Ending EFS for a customer is a defined procedure with three possible actions: move the customer's traffic off EFS, remove the eligibility mark that the platform placed on the customer, or delete the customer's user profile.

Each action connects to routine status checks. Moving traffic is also the response when `programs.efs.status` reads `rejected`. After the mark is removed, `programs.efs` on the user profile reads `null`, which is expected. For a customer who gets zero data retention (ZDR) instead of EFS, separate rules for stopping ZDR replace the `rejected` response.